A product manager keeps a roadmap page as a Claude Code artifact. While Claude updates it, she spots `Refusing to apply edits` along with `a hook is configured for file edits in this session`, and she isn't sure whether to step in. The refusal concerns one-step updates, small file changes included in a publish, which Claude Code disallows when the session has a `PreToolUse` hook or mod on `Edit` or `Write`.

Her response depends on what happens next:

* If Claude goes on to edit the file and publish it, she does nothing.
* If Claude stopped at the message, she asks it to edit the file and publish.
* If the message keeps coming back, she quits and relaunches Claude Code.
* If it returns even after the relaunch, she turns off one-step updates.

The refused attempt published nothing and left the file unchanged.